**Q: What did Copy.ai's marketing chief think Claude added to the quality of the writing?**

Kyle Coleman, Chief Marketing Officer at Copy.ai, said Claude helped the company deliver "more human-like, creative content." He explained why that mattered: "In the content creation field, quality and creativity are critical. Marketers need to have confidence in the outputs being generated." Coleman added that Claude empowered marketers to produce crucial materials that can significantly affect their marketing efforts. His remarks appear in Anthropic's case study on Copy.ai, a go-to-market AI platform that was then using the Claude 3 models Opus, Sonnet and Haiku.